**A teammate claims Sonnet and Haiku share a version number and that upgrades to the smaller Claude models never break anything. True?**

Neither claim holds. The latest Sonnet model is Claude Sonnet 5.6, while the latest Haiku model is Claude Haiku 5.5, so the numbers differ. Both models also have documented breaking changes and behavior differences, and Claude Haiku 5.5 adds new features as well. Anthropic describes these in "What's new in Claude Sonnet 5.6" and "What's new in Claude Haiku 5.5", which are worth reading before you switch. To decide whether the upgrade suits your application, build benchmark tests for your use case, run them with your actual prompts and data, and compare accuracy, response quality and edge-case handling across the models.